Who determines the cost of Claude fast mode depends on where the requests run. In one case the price-setter is Google Cloud, so a developer budgeting for faster output from a model such as Claude Opus 5.6 should look up Cloud platform pricing. That case is Claude Models on Google Cloud (Google managed), a platform distinct from the similarly named Anthropic managed offering.